**What to do after Claude gives an unhelpful answer**

An unhelpful first answer from Claude does not have to be the last one. The user can send further instructions about what to do next, clear up what the original prompt meant, or ask Claude to write its answer again. Someone who received a recipe with meat in it, for example, could clarify that the dish needs to be vegetarian. All three of these responses count as giving Claude feedback.